**Can I use my own Google Cloud encryption key with Claude, and what does the setup involve?**

Yes. The feature is called customer-managed encryption keys (CMEK), and it works with Google Cloud KMS. Setup has three parts: you create a Cloud KMS key, you give Anthropic access to that key, and you put the key to use in Claude. It applies to Claude Platform, Claude Enterprise, and Claude Models on Google Cloud (Anthropic managed).

If you use Claude Code, it can set the feature up for you. Give it this prompt:

```text
/claude-api help me configure a customer-managed encryption key with Google Cloud KMS
```

You can also create the key by hand, in the Google Cloud console or with the gcloud CLI.